Priya runs cloud infrastructure at a shipping company where all Microsoft Foundry traffic passes through an Azure API Management instance her team operates. She is rolling out the Claude add-ins for Excel and Word and wants their requests to take that same route.

The add-ins' Foundry direct connection, which normally calls the Foundry resource itself, can be pointed at an organization's own gateway or proxy. Priya sets the manifest parameter `azure_base_url` to the gateway's base URL. The URL must use HTTPS and must include the path:

```
azure_base_url=https://ai-gateway.example.com/foundry/anthropic
```

The value is the one she would set as Claude Code's `ANTHROPIC_FOUNDRY_BASE_URL`, so if her developers already run Claude Code through this gateway, she copies it from there. She still supplies `azure_resource_name` for the resource behind the gateway.